Mei-Ling, a platform engineer at a game studio, is building a chart of changes to Claude usage credit caps. She wants company-wide caps shown separately from caps on one person or one team, and so far she has been guessing the scope from the size of the number.

The Claude Compliance API states the scope directly. In the feed at `GET /v1/compliance/activities`, both `extra_usage_spend_limit_created` and `extra_usage_spend_limit_updated` include `limit_type`, a string giving the type of spend limit. Example values are organization, seat_tier, member, service and group.

```python
bucket = activity.get("limit_type") or "unknown"
```

The field is optional and may be null, which is why this Python line falls back to a label of her own. The five values are examples, so her chart should also accept a string outside that list.